Checking what role a service account has in each of its workspaces can be done from the membership list itself. When the Claude API lists a service account's workspaces, each item in the `data` array reports the account's role in that workspace, for instance `workspace_admin`. The field carrying this value is `workspace_role`, and the list comes from the beta List Workspaces For Service Account endpoint at `GET /v1/organizations/service_accounts/{service_account_id}/workspaces`, which requires an `org:admin` OAuth access token.